**Decision guide: a new model is out, so what happens to your Agent Skill?**

This guide applies Anthropic's March 2026 guidance for skill-creator. It assumes you have evals, which are tests that check Claude does what you expect for given prompts.

**Start by measuring.** Run benchmark mode, which Anthropic suggests using after model updates or while iterating on a skill. It applies your evals as a standardized assessment and tracks eval pass rate, elapsed time and token usage. Results stay with you, whether stored locally, in a dashboard or in a CI system.

**If the skill now behaves differently:** treat it as a possible quality regression. Skills can shift as models and their surrounding infrastructure evolve, and evals run against the new model give early warning before your team's work is affected.

**If the base model passes without the skill loaded:** general capabilities may have outgrown it. Its techniques may now be part of the model's default behavior, which makes the skill unnecessary, not broken. This mainly concerns capability uplift skills, those that help Claude do what the base model can't do or can't do consistently, and which may matter less as models improve.

**If yours is an encoded preference skill:** check fidelity. These skills take steps Claude can already perform and order them by a team's process, as in an NDA review against set criteria or weekly updates drafted from various MCPs' data. Anthropic considers them more durable, but only as valuable as their match to the actual workflow.

**If you can't tell whether a change helped:** use comparator agents. They run A/B comparisons of two skill versions, or of skill versus no skill, and judge the outputs without knowing which is which.